`auto` is the permission policy in Claude Managed Agents (beta) under which the server evaluates every tool call before it runs. The evaluation draws on context such as which tool is being called, the input of the call, the calls the agent made earlier, and your intent, which means what you have asked for. Because that context varies, the server can handle two calls to the same tool differently.